A custom policy program in the NVIDIA OpenShell demo of anthropics/claude-quickstarts can turn away a Claude Managed Agents session early or late. The early chance comes before anything exists, with the session token on stdin; the program may also print `key=value` sandbox labels there, which later calls read from `ON_WORK_LABELS`. The late chance comes just before the worker starts. Either way, exiting non-zero refuses. When a new sandbox is needed, the program writes its policy to a given file instead of `policy.yaml` being filled in, and a non-zero exit leaves no sandbox created. These are the `admit`, `start` and `policy <file>` calls of `ON_WORK_HOOK`.